**Q: My MCP server exposes resources, including a UI page. Claude Code lists the others but skips the page. Bug?**

If that page is an MCP Apps UI resource, the omission is intended. Claude Code's `ListMcpResourcesTool` lists the resources exposed by connected MCP servers, and it excludes MCP Apps UI resources, which are pages for a host application to render. The server's other resources are what the listing covers. Reading a resource is a separate step with a separate tool: `ReadMcpResourceTool` reads a specific MCP resource by URI. In short, `ListMcpResourcesTool` shows what the connected servers expose, minus the UI pages, and `ReadMcpResourceTool` reads one resource once its URI is known.